During a Zoom meeting, apps with real-time access to content are flagged by an icon with a tooltip, which carries three pieces of information: details about the app, the content type it is accessing and the approving account. The feature works from Zoom client 5.6.7 and Meeting SDK 5.9.0 onward. Its name is the Active Apps Notifier, abbreviated AAN, and the zoom-oauth skill in the Zoom plugin for Claude (anthropics/knowledge-work-plugins) documents it.